**Claude Mythos access for protectors of critically important infrastructure**

Organizations that protect critically important infrastructure and meet strict security control requirements were the focus of a continuing expansion of access to Claude Mythos, according to Anthropic's statement of August 21, 2026. Anthropic said it was carrying out this work together with its U.S. Government partners. The channel for that access was Project Glasswing, which the company had started in April of that year.